**Q: Does function invocation work with Claude under Microsoft.Extensions.AI, or would I have to write my own adapter?**

It is supported by Anthropic's own SDK. The official Anthropic C# SDK supports integration with `IChatClient` from Microsoft.Extensions.AI, and that integration includes function invocation. An application built on Microsoft.Extensions.AI can therefore use Claude through the official SDK.

The same SDK offers tool use through other routes as well. Tool use is supported via the Messages API, and `BetaToolRunner` handles automatic tool execution loops, although that helper is beta. For a codebase already organized around `IChatClient`, the Microsoft.Extensions.AI integration is the route that matches the abstraction you have.